Wei wants to try the practices from a Claude Academy course next sprint, but the build pipeline belongs to another team and he has only read access to it. He is unsure whether he can begin anything at all before getting permissions sorted out.

For "The AI-native SDLC playbook", the course on bringing Claude into the software development lifecycle (SDLC), the general prerequisites for running its plays are being comfortable working in Claude Code day to day and having a Git repository and CI pipeline he is allowed to change. Wei should therefore request that pipeline access. Meanwhile, each play names its own prerequisites under "Getting started", and several plays have none. He can read those entries to find a play whose listed requirements he already meets.